# Included Servers Compared with Other Options in the Operations Plugin

Anthropic's Operations plugin, part of the `knowledge-work-plugins` repository, sorts the tools it can connect to into categories. A placeholder beginning with `~~` represents each category in the plugin's files. For every category, `CONNECTORS.md` distinguishes included servers, meaning the MCP servers (tool connectors) that come with the plugin, from other options that a user can connect instead. Five of the categories compare as follows.

| Placeholder | Included servers | Other options |
|---|---|---|
| `~~project tracker` | Asana, Atlassian (Jira) | Linear, monday.com, ClickUp |
| `~~knowledge base` | Notion, Atlassian (Confluence) | Guru, Coda |
| `~~calendar` | Google Calendar | Microsoft 365 |
| `~~chat` | Slack | Microsoft Teams |
| `~~procurement` | None | Coupa, SAP Ariba, Zip |

Project tracking and knowledge bases each come with two included servers, and Atlassian appears in both pairs. For tracking projects it appears as Jira, next to Asana. For the knowledge base it appears as Confluence, next to Notion. The alternatives differ in number: three for the tracker (Linear, monday.com and ClickUp) and two for the knowledge base (Guru and Coda).

Calendar and chat follow a simpler pattern of one included server and one alternative. Google Calendar is paired with Microsoft 365 as the other option, and Slack is paired with Microsoft Teams.

Procurement stands apart from the rest. Of all the plugin's categories, it is the only one for which no MCP server is included. Coupa, SAP Ariba and Zip are the products listed for a user to connect under `~~procurement`.